# Code review: a permission policy in Claude Code server-managed settings

An Owner on a Claude for Enterprise plan submitted this JSON for the organization's server-managed settings, the Claude Code configuration delivered from Anthropic's servers (Claude for Teams plans have the feature too). The description read: "Blocks network calls, locks the env and secrets files, and stops developers from loosening permissions."

```json
{
  "permissions": {
    "deny": [
      "Bash(curl *)",
      "Read(./.env)",
      "Read(./.env.*)",
      "Read(./secrets/**)"
    ],
    "disableBypassPermissionsMode": "disable"
  },
  "allowManagedPermissionRulesOnly": true
}
```

**What the configuration does.** It enforces a permission deny list. Setting `disableBypassPermissionsMode` to `"disable"` turns off `bypassPermissions` mode, and `allowManagedPermissionRulesOnly` limits which permission rules from developers' settings apply. The JSON itself is correct.

**Comment on `Bash(curl *)`.** "Blocks network calls" overstates this line. The rule matches `curl` as Claude writes the command, so `sh -c 'curl …'` gets past it. Network enforcement that doesn't depend on the command text requires a sandbox block with `allowManagedDomainsOnly`. Please add one if restricting the network is the goal.

**Comment on the three `Read` rules.** "Locks the files" is also too strong. With these rules alone, programs such as scripts and MCP (Model Context Protocol) servers can still open `./.env`, files matching `./.env.*`, and everything under `./secrets/`. Setting a managed MCP allowlist limits which MCP servers developers can run.

**Verdict.** Approve the JSON, rewrite the description to state both limits, and follow up with the sandbox block and the managed MCP allowlist.